Three things reach Anthropic when a Claude Managed Agents agent (beta) uses an internal Model Context Protocol (MCP) server through a self-hosted sandbox worker. The first is the set of tool definitions declared on the agent. The second is each call's input, and the third is whatever result the worker posts in return. This describes the setup known as wrapping an MCP server as custom tools, where your worker is the MCP client and runs the calls against the server on your network.